Nomura Research Institute (NRI), according to Anthropic's case study, became the first company in Japan to obtain the AWS Generative AI Competency. The case study also describes NRI as the only one providing Gen AI-specific consulting and system integration services. It mentions both points while explaining that NRI implemented its Claude document review solution in Amazon Bedrock.